# Design note: credentials and credits for unattended Claude Code jobs

**Context.** A team runs `claude -p` jobs in CI, where nobody is present to answer a prompt. Two failures matter for this design: a missing credential and an empty Console balance.

**Authentication.** A session with no valid credential reports `Not logged in · Please run /login`. At a terminal, `/login` resolves it with a Claude subscription or Console account. CI offers no interactive login, so the jobs use an `apiKeyHelper` script, which fetches a key at startup. Any job that relies on the `ANTHROPIC_API_KEY` environment variable instead must have it set and exported in the shell that launches `claude`.

**Jobs that depend on a stored claude.ai login.** Before v2.1.318, signing in again to the same claude.ai account and organization made Claude Code remove the stored login before it saved the new one. If `claude -p` jobs exit with `Not logged in` when someone signs in again, the remedy is to update Claude Code where that sign-in runs. The team therefore tracks the version used for signing in.

**Credits.** Jobs that use a Console API key fail with `Credit balance is too low` once the organization's prepaid credits run out. The team adopts three measures:

1. Add credits at platform.claude.com/settings/billing when the balance is exhausted.
2. Enable auto-reload on that page, so the balance refills before reaching zero.
3. Set per-workspace spend caps in the Console, so one project cannot drain the balance of the whole organization.